Every job on a team of people and an AI agent raises the same questions. Who is the lead, a specific named person or the agent? Who does the drafting or preparation? At what frequency does the job run, and how is the result checked? The roster prompt in the Claude Academy course "Building Effective Human-Agent Teams" has an AI answer all four for each job in the roster it proposes.